**Easily confused pairs in MCP tunnels on Claude Platform**

MCP tunnels (research preview) let Claude Managed Agents and the Messages API call Model Context Protocol servers in a private network. Several settings come in pairs that look alike and do different work.

**`mcp-client-2025-11-20` and `mcp-tunnels-2026-06-22`.** The first is an MCP connector beta, sent in the `anthropic-beta` header of a Messages API request. The second is a separate beta for the Tunnels API. A Messages API call to a tunneled server keeps the standard MCP connector body and header, exactly as for any remote MCP server, and only its `url` reflects the tunnel.

**Programmatic access and manual credentials.** Both are ways to authenticate tunnel setup. Programmatic access works through Workload Identity Federation and fits when an OIDC identity provider is available, for instance a Kubernetes cluster, cloud IAM or SPIFFE. Manual credentials fit when there is no such provider, and they also suit testing.

**A workspace-scoped and an organization-scoped Developer API key.** Either can authenticate a Messages API request to a tunneled server. The workspace-scoped key must be scoped to the workspace where the tunnel was created. The organization-scoped key must travel with an `anthropic-workspace-id` header naming that workspace. A CLI sign-in token for the workspace is another accepted credential.

**Subdomain and Path.** These are the two values the Claude Console asks for after you select a tunnel for a Managed Agents agent. **Subdomain** tells your proxy, the routing component in your network, which MCP server to route to. **Path** is set by what that upstream server expects. The **Resolves to** line shows the exact URL that results from both.